**Checking access before an event subscription starts**

Suppose an authenticated user asks a Slack MCP server for events from a particular channel. Before accepting, the server has to confirm that this user can access that channel. The general rule is that, for any authenticated caller, permission MUST be verified for the requested event type together with the given arguments at the moment of subscribing. The Model Context Protocol's Events extension, defined in SEP-3415 (created 2026-10-05), sets this out as its subscribe-time authorization requirement.